Turning a product's full documentation into an interactive knowledge base can be as direct as embedding all of it in a Claude prompt and letting users ask questions. The approach also works for a book, a paper or a podcast transcript, and for a coding assistant that holds key sections or a summary of a code base for auto-complete and Q&A. Complete long material, with its images, adds no response latency when the application uses prompt caching.